A wealth adviser has five years of a company's financials in a folder and wants to know what the business is intrinsically worth. He wonders which tool in Anthropic's financial-services repository fits, and whether it will use his own numbers.

The dcf-model skill in that repository is meant for exactly these requests: valuing a company with DCF (discounted cash flow) methodology, running an intrinsic value analysis, or building a detailed financial model with growth projections and a terminal value, which is the value assigned to cash flows beyond the projection years. On data, the skill's default is to use all of the information the user provides together with the MCP servers that are available, such as connectors supplying structured financial data. His historical financials would therefore go into the model alongside whatever connected data sources are configured.